# Questions and answers: time limits, wording and effort in Claude Code 2.1.332

All answers describe Claude Code 2.1.332, released November 25, 2026.

**How long does tap-mode voice dictation keep listening?**
The release extended it to 60 seconds without new words or 10 minutes. The earlier limits were 15 seconds and 2 minutes.

**Is my dictated text sent when the limit is reached?**
No. The text stays unsent, and tapping again adds to it.

**Did the VS Code extension get longer dictation too?**
Yes. Voice dictation there was changed to stop by itself after 60 seconds without recognized speech or after 10 minutes, also up from 15 seconds and 2 minutes.

**Can `awsCredentialExport` still hang indefinitely?**
It can't. It used to wait forever, and this version made it time out after 10 minutes.

**Where did the word "routine" go?**
Three places changed their wording: `/schedule`, permission prompts, and the cloud offer that `/loop` makes. Each now says "cloud scheduled task" in place of "routine" or "cloud schedule".

**Do I have to stop typing `/routines`?**
No, that command continued to work after the wording change.

**What happens to my effort level when I change models from the Claude mobile app or claude.ai?**
If you have saved no effort level for the new model, the switch keeps the level you saved for the previous one. The carry-over introduced in 2.1.332 covers only that case, where the new model has no saved level.